Install as app, the beta Claude Desktop feature that installs artifacts as desktop apps, has limits at launch for certain organizations. Apps aren't available to organizations with HIPAA-ready configurations. In Claude for Teachers and in K-12 organizations, full access, the permission that lets an app run programs and read, change, or delete files, isn't available. Installing apps may also be off or unavailable for these education users.